An editor at a sports site wants background briefs within ten minutes of asking. Lena, the developer, has a lead Claude agent that splits the research among helpers, and she considered simply telling them all to hurry. A general push for speed would not convey the ten-minute figure.

When you have a latency target in mind and want the team to pace itself against it, the Claude Cookbook's multi-agent latency notebook (Python) recommends a latency budget rather than latency pressure, the one-sentence reminder that time matters. The budget rides on the shared clock line each agent sees before every turn, for example `[elapsed 252s / 600s]`, with no added prompt text.

```python
result = await run_team(QUESTION, latency_budget_seconds=600)
```

Budgets suit longer tasks better than brief ones, and they can be overrun. The notebook's default model is `claude-fable-5-1`; the approach is not fully tested on Claude Opus 5 and earlier.